Real-time cost data for Amazon Web Services, with an offline fallback, comes from an MCP (Model Context Protocol) server called AWS Pricing. Service documentation, regional availability and architecture best practices come from a second MCP server, AWS Knowledge. The Claude marketplace plugin that connects to both of them, for enhanced accuracy according to its claude.com listing, is Migration to AWS (migration-to-aws).